**Dialogue: two engineers set up prompt capture in Anthropic SDK traces**

**Mira:** Our OpenTelemetry spans from the Anthropic Python SDK don't show what we asked Claude.

**Dev:** The `traces.content_mode` option starts at `metadata_only`. Change it to `content` and prompts and responses get included.

**Mira:** In code or in the environment?

**Dev:** Either one. `ANTHROPIC_OPEN_TELEMETRY_TRACES_CONTENT_MODE=content` works. Content mode, the content limit, propagation and the on/off switch all have variables. `tracer_provider` and `conversation_id` have none listed, and we want our own provider, so we need code:

```python
client = Anthropic(
    open_telemetry={"tracer_provider": provider, "traces": {"content_mode": "content"}}
)
```

**Mira:** So `provider`, the tracer provider we built, receives the spans, and content is recorded. Could I pass only the provider and leave content mode to the variable?

**Dev:** No. Once `open_telemetry` is set like this, it overrides all the `ANTHROPIC_OPEN_TELEMETRY*` variables, which is why both settings are in the dictionary.

**Mira:** And grouping the turns of one chat?

**Dev:** Add the ID on a copy of the client:

```python
message = client.with_options(
    open_telemetry={**client.open_telemetry, "conversation_id": "conv_42"}
).messages.create(
    model="claude-opus-5-6",
    max_tokens=1024,
    messages=[{"role": "user", "content": "Hello, Claude"}],
)
```

`with_options()` replaces `open_telemetry` completely, so we begin from `client.open_telemetry` to preserve the provider and content mode. The ID is exported in both content modes, so keep secrets and personal data out of it.